**Q: What's the full checklist for letting a Claude Managed Agents agent read release notes on a few known websites?**

Two settings in two places.

First, in the agent config, the web tool has to be `enabled: true` in the prebuilt toolset. `web_search` finds pages and `web_fetch` reads a URL. For reading known pages:

```yaml
type: agent_toolset_20260401
configs: [{name: web_fetch, enabled: true}, {name: web_search, enabled: false}]
```

Second, if the environment uses `limited` networking, add those sites to its `allowed_hosts`. With no hosts listed, the web tools return no page or search result even though they are enabled. Hosts in `allowed_hosts` are opened to the sandbox too. Since you know the sites in advance, also add them to the tool's `allowed_domains`.